# Review: a pull request that modernizes a team's Claude Code setup

The author's description lists five changes:

```text
1. Delete .claude/commands/ because custom commands are gone
2. Remove Task(...) from settings and agent definitions
3. Drop the -p flag from scripts because headless mode was retired
4. Rename the README heading "Slash commands" to "Commands"
5. Add isolation: worktree to the refactoring subagent's config
```

**Item 1: please revert.** Custom commands were renamed, and they are now called skills. Files in `.claude/commands/` still work, so deleting the directory would remove working functionality. Change the wording in the README to "skills" and leave the files in place.

**Item 2: please revert.** The `Task` tool that started subagents (assistants that handle a delegated task in their own context window) is now the Agent tool. `Task(...)` continues to work in both settings and agent definitions, so these entries are not dead configuration.

**Item 3: please revert.** Headless mode is the old name for non-interactive mode. The `-p` flag is the same and so is the behavior. The scripts should keep the flag, and only their comments need the new name.

**Item 4: approved.** Claude Code dropped "slash" from its product copy, and the term is now simply "commands".

**Item 5: approved.** `isolation: worktree` in a subagent's config is one of the two ways to enable worktree isolation, the mode that runs Claude in a separate git worktree. The other way is the `-w` flag, which deserves a line in the README as well.